**Shell variables for the Claude apps gateway AWS walkthrough**

`AWS_REGION`, `ACCOUNT_ID`, `VPC_ID`, and `PRIVATE_SUBNETS` are the four values that the commands in the Claude apps gateway AWS walkthrough read from your shell. The gateway is the private endpoint for Claude Code sessions. Export all four before provisioning anything:

```bash
export AWS_REGION=us-east-1   # a US region where Bedrock serves the Claude models you need
export ACCOUNT_ID="$(aws sts get-caller-identity --query Account --output text)"
export VPC_ID=<your-vpc-id>
export PRIVATE_SUBNETS="<subnet-id-a> <subnet-id-b>"
```

The subnet IDs are quoted together and separated by a space.